To learn which directories the user approved, an MCP server written with Python's fastmcp runs one line:

```python
roots = await ctx.list_roots()
```

TypeScript takes three steps, as the server-capabilities reference of the `build-mcp-server` skill shows. The server stores the result of `server.getClientCapabilities()` as `caps`, tests `caps?.roots` to confirm client support, and only then calls `await server.server.listRoots()`. What comes back from that call is a list of entries like `{ uri: "file:///home/user/project", name: "My Project" }`, pairing a `file:///` URI with a name. These entries are the MCP roots.